A demand generation manager at a company selling software to other businesses wants to reward both the webinar that first attracts a buyer and the demo request that closes the deal, without dropping the contacts in between.

Position-based attribution, also called U-shaped, does this. Attribution determines which marketing touchpoints get credit for a conversion. As the performance-report skill in Anthropic's marketing plugin describes it, the position-based model gives 40% of the credit to the first touch and 40% to the last, and splits 20% among the middle touches. It is best for valuing both discovery and conversion.

The skill recommends it as a reasonable middle ground for most B2B (business-to-business) companies, while noting its limitation: the weighting is somewhat arbitrary. For this manager, the webinar and the demo request would each receive 40%, and the intervening touches would share the remainder.